**Typing ahead while Claude is still busy**

Noor is a QA engineer who asked Claude Code to rewrite a batch of flaky tests. With a meeting about to begin, she types the pull request command while Claude is still working, hoping it will run as soon as the tests are done. What she finds afterward is `/ship can't start from a queued message`.

Claude Code's `/ship` command, which opens a pull request or merge request, can't be launched from a message that was queued. The same limit applies to `/steward`, the command that has Claude follow up on an already open pull request, and its message reads `/steward can't start from a queued message`.

The fix is timing. Noor waits until Claude has finished, then types `/ship` again at the Claude Code prompt.